`/litigation-legal:chronology [slug]` and `/litigation-legal:claim-chart` are commands in Anthropic's `litigation-legal` plugin. The chronology command builds or updates a chronology from declared document sources and uploads, tagged by significance per matter theory. The claim-chart command builds or reviews an element chart with gap detection. That chart is either a patent claim chart (infringement, invalidity or review) or a civil element chart for any cause of action or defense.